Saved data in an artifact, such as tasks in a tracker, becomes visible when that artifact is on a Claude profile. Anyone signed in to Claude can see its shared data, which may include data the page doesn't show. They see it as it is now, so check the data before adding the artifact and again whenever you save more. People who aren't signed in don't see it. If someone makes their own copy, that copy starts with no saved data. Adding artifacts to a profile is available on Ultra plans, where profiles are in beta.